**Models with a 1M window by default on Agent Platform**

Run Haiku 5.5, Opus 4.7 or later, Sonnet 5 or later, or one of the Fable models in Claude Code through Google Cloud's Agent Platform (formerly Vertex AI), and the context window is 1M tokens from the start. Appending `[1m]` to the model ID is unnecessary for these. Anyone who prefers the smaller 200K window can opt out with an environment variable:

```bash
export CLAUDE_CODE_DISABLE_1M_CONTEXT=1
```